**Post-incident review: a pilot where nothing arrived in the customer's bucket**

*Context.* Our company serves Claude to end customers through Claude Models on Google Cloud (Google managed), with Enterprise Frontier Safeguards (EFS, in beta) storing retained prompts and responses in Cloud Storage. One end customer, Northwind, holds its own encryption key and bucket. We set them on Northwind's user profile with the data controls API, which is also in beta.

*What happened.* Test traffic for Northwind went out through our main EFS project, the one where we had saved our own bucket. Northwind found nothing in its bucket.

*Cause.* A project that sends Messages API requests for a customer with its own storage must have no EFS bucket set, and no other organization may use it for EFS. If either condition is broken, the requests might fail or the data might never reach the customer's bucket. The project holding our saved bucket is ruled out explicitly. We had also skipped the first step, which is getting the full procedure from our Anthropic account team.

*Second finding.* An engineer checking the project with an internal script was refused. On the models EFS covers, the EFS project turns away any request that has no active user profile, so our own traffic belongs in a different project, as does traffic from end customers without EFS.

*Actions.*

1. Have the account team set up the projects that send Northwind's requests.
2. Move internal scripts to a non-EFS project.
3. List Northwind's bucket as one of ours in the inventory. A Google Cloud project can hold EFS buckets for a single organization, and a bucket we set on a profile counts as ours.
4. Update the review rota to show that Northwind's Safety Cases, the reports raised when automated review finds possible misuse, are delivered to Northwind's bucket.